**If someone does Cowork-type work from inside claude.ai chat, where does it show up in the per-user analytics?**

Look at `chat_cowork_unified_metrics.sessions` in the List User Activity response. This object, of type `AnalyticsChatCoworkUnifiedSessionsMetrics`, holds Cowork session activity recorded while members had Chat and Cowork unified (Cowork's features inside claude.ai chat) turned on. Each field is the same measure as the identically named field in `cowork_metrics`; for instance, `sessions.action_count` corresponds to `cowork_metrics.action_count`. The endpoint requires a Claude Enterprise plan and an API key with the `read:analytics` scope, and `chat_cowork_unified_metrics` is omitted where the unified mode is not available.

```bash
curl https://api.anthropic.com/v1/organizations/analytics/users \
    -H 'anthropic-version: 2026-10-21' \
    -H "Authorization: Bearer $ANTHROPIC_API_KEY"
```